**Q: The cookbook's repository reviewer works nicely when I run the notebook by hand. What do I put on a schedule, the notebook itself?**

Schedule `scheduled_review.py`, the companion script that sits beside the notebook in the Claude Cookbook recipe "Build a scheduled repository reviewer" (Claude Agent SDK, Python). Each review cycle is one invocation of that script. It runs from its own service directory, meaning a directory set aside for the job, and it takes the repository to review as its argument. It carries the same output schemas and the same reply readers (the code that parses the agent's structured answers) as the notebook.

Read the script once before you schedule it. Keep the service directory outside the repository under review, because the script refuses to start when either one is inside the other.